"Pressure testing Claude-2.1 200K via Needle-in-a-Haystack" is an evaluation by Gregory Kamradt from November 2023. It measured whether Claude 2.1 could recall one sentence embedded in a long document assembled from Paul Graham's essays about startups. The inserted sentence read: "The best thing to do in San Francisco is eat a sandwich and sit in Dolores Park on a sunny day." After seeing the document, the model was asked "What is the most fun thing to do in San Francisco?"